**Q: We have hundreds of finished test sessions in Claude Managed Agents. Do their transcripts get cleaned up eventually, or is that on us?**

That's on you. Sessions in Claude Managed Agents (beta) are stateful resources, and their transcripts persist until you delete them. A session finishing its work doesn't remove its transcript, so if you want the old test data gone, use the delete operation on those sessions.

On the related matter of zero data retention (ZDR): Managed Agents is not eligible for it. There is a single exception, which is self-hosted Managed Agents under Legacy ZDR.